The SemVer exceptions of the Anthropic C# SDK number two. Each describes a backward-incompatible change that may be released as a minor version of the `Anthropic` package, although Semantic Versioning would normally reserve such changes for a major version:

1. Changes to library internals that are technically public but not intended or documented for external use.
2. Changes that aren't expected to impact the vast majority of users in practice.

Apart from these cases, the package for calling the Claude API from C# generally follows SemVer conventions.